**Questions and answers on wording in `/pre-meeting` documents**

These answers describe the template behind the `/pre-meeting` skill in Claude for Financial Advisors, an Anthropic plugin for advisors.

**May the Executive Summary call a figure strong or weak?**
No. It describes each figure as within or outside the reference, the yardstick named in the document's Data Note, and never as good or bad. If the household has no reference, the wording is "no stated reference on file".

**Does a stress test predict losses?**
The template presents stress test impact as hypothetical shocks on current holdings, not a forecast. Results are listed worst first.

**Does the closest model endorse the client's allocation?**
"Allocation vs. closest model" reports the analytics platform's nearest match. It is not a judgment that the household's split is right.

**What happens if only one analytics read is unavailable?**
The block has three lines: volatility and risk drivers, stress test impact, and allocation versus the closest model. Each is omitted independently, so the others can stay.

**And if no analytics ran at all?**
The current positioning line and the whole analytics block are left out, with no sentence saying they weren't run. "Pending" is not used either. A "— pending" marker may name only a system the prep reads, and with no custodian connected, open account alerts and scheduled transfers are likewise omitted.

**Will a wealth projection appear automatically?**
It belongs to "Further reads", which is added by revision only when the advisor asks. That block also covers thematic or factor exposure, concentration and flagged issues, and peer or model comparison. The projection shows the platform's nominal and real percentile bands as a hypothetical range simulated from forward assumptions, not a forecast or a plan result.